Ending a zero data retention (ZDR) offer on the Claude API takes a platform two steps, and their order is fixed. The steps apply to an end customer, meaning one of the platform's customers who applied to Anthropic for ZDR. The platform begins by telling the end customer. After that, it moves the end customer's requests to its workspace with 30-day retention.